A gardening-advice subscription puts failed disconnections in a queue that someone clears weekly. That delay matters for one kind of request.

In the Claude Platform OAuth beta, a `503` from `https://auth.claude.com/v1/oauth/revoke` marks an unfinished revocation, and the retry window depends on the target:

- With `connection_id`, which names one connection, retry at any time.
- With `user_profile_id`, which covers all your app's connections on a user profile, retry within a day.

A `user_profile_id` retry sent later than a day still ends active connections. It doesn't revoke what remains of the connections that the failed request ended, such as their OAuth tokens. To clear those remains, send each stored `connection_id` in its own request.

The gardening team should retry profile-wide failures with backoff inside the day, using a new client assertion (the JWT that authenticates the app), and keep connection IDs for late cases.